**Q: Claude for Outlook reads the email I have open, but inbox search and triage don't work. Why the difference?**

Check whether Microsoft Graph consent has been granted. Claude for Outlook reads the open email or event through Office.js, but it uses Microsoft Graph for anything that spans your mailbox or calendar. Features that look beyond the open item need Graph consent and don't work without it. They include:

* search
* triage
* reading a whole thread
* free/busy lookups
* move or flag actions

In an organization, an administrator can grant Microsoft Graph consent once for everyone, so ask your IT administrator whether that has been done.